**Staying in plan mode during a non-interactive Claude Code resume**

To keep a planning session in plan mode when you resume it with `-p`, Claude Code (v2.1.246 or later) needs a way to present the plan for approval. That is why the command must include `--permission-prompt-tool` and must not include `--permission-prompts none`.

Any one of several other things blocks the restore: `--permission-mode`, `--dangerously-skip-permissions` or `--fork-session` on the command line, a run started through channels, the `permissions.denyInsteadOfPrompting` setting being on, or a deny rule that removes the `ExitPlanMode` tool. The same checklist governs both `claude -p --resume` and `claude -p --continue`.